**I'm putting together a four-quadrant chart of retail chains. I seem to remember that the Market Researcher plugin suggests online versus offline presence for that kind of business. Did I get that right?**

Yes, and it is one of two options. The Frameworks Reference (`references/frameworks.md`) in the competitive-analysis skill of the Market Researcher agent plugin, in Anthropic's anthropics/financial-services repository on GitHub, lists common axis pairs for a 2x2 matrix, meaning a grid built by crossing two dimensions. Its Consumer/Retail entry reads: "Price point × Product range, Online × Offline presence". Online and offline presence therefore form the two axes of one matrix, and price point crossed with product range forms the other.